Signups for a freelancer invoicing tool jumped in its first week, and the founder is drafting a celebratory note to his advisers. One of them replies by asking how many people have actually sent an invoice.

Anthropic's Founder's Playbook advises founders to define what a false positive looks like for their specific product, meaning numbers that resemble product-market fit without being it. Its examples are signups without activation, revenue without retention, and initial enthusiasm without repeat usage. When the data arrives, the guide says to ask Claude to make the adversarial case against the founder's own traction: "what would a skeptic say about these numbers?" The reason is that launch energy comes from short-lived forces, such as friends or a Hacker News spike, which don't reliably predict week six or week twelve.